An orchestra runs one MCP server for rehearsal calendars and another for its sheet-music inventory, and the developer wants each reachable by Claude under its own name. The proxy in MCP tunnels on Claude Platform (research preview) does this by hostname.

For each incoming request, the proxy cuts the `tunnel_domain` suffix off the hostname, then looks up the subdomain that remains in `routes`. A request to `calendar.abcd1234.tunnel.anthropic.com` leaves `calendar`, which selects that upstream URL. Because the lookup depends on removing the suffix first, `tunnel_domain` is required.

The relevant part of `config/mcp-proxy.yaml`, with made-up server addresses, looks like this:

```yaml
tunnel_domain: abcd1234.tunnel.anthropic.com
routes:
  calendar: http://calendar-mcp:9000
  scores: http://scores-mcp:9000
```

`routes` is a flat map whose keys are subdomains and whose values are upstream URLs. Writing it as a YAML list is the wrong shape.